Saving a tool call is possible whenever a Claude Code user already knows which file matters. Merely typing the file's name leaves Claude to fetch it with a Read call, or to run a search if it has to locate the file first. Attaching the file to the message removes that step, and the way to attach it is to @-mention it. The tip appears in Lydia Hallie's "Maximizing the value of your Claude Code sessions," dated August 14, 2026.